Something keeps erasing a field in the database of a warranty-claims triage app. Each retailer's link to Claude billing has an identifier right after setup, and about an hour later the identifier is blank.

The renewal job copies the whole token response over the stored row. In Claude Platform OAuth (beta), the token endpoint returns `connection_id` for a `billing:attribution` connection only on the `authorization_code` grant, which is the exchange that follows the customer's approval. A `refresh_token` grant leaves it out.

The fix has two parts. The app saves `connection_id`, a value such as `ocon_01HV9Z`, when it exchanges the code. Later refreshes update only the token fields and leave that column alone. The ID is worth keeping because the revocation endpoint, `https://auth.claude.com/v1/oauth/revoke`, accepts `connection_id` to end that one connection.